**Q: I ran `claude --cloud` with my session's ID and got "Attaching to an existing cloud session is not enabled for your account." Do I need a plan upgrade just to send it a follow-up?**

The cause is the command you typed. Claude Code shows `Attaching to an existing cloud session is not enabled for your account.` when you pass `--cloud <session-id>` and leave out `-p`.

To deliver a message from your terminal to a cloud session that already exists, put the message after `-p`:

```bash
claude -p "your message" --cloud <session-id>
```

Replace `<session-id>` with the ID of the session you want to reach and put your follow-up instruction between the quotes.